There are two equivalent ways to tell Claude that a tool call is over without reporting an error. One is to send a `tool_result` block that leaves out both `status` and `is_error`. The other is to state the ending explicitly with `status: "completed"`. Under async tools on the Claude Messages API, which Claude Opus 4.8 and newer models support, either form ends a test run that you earlier answered with `status: "running"`. In batch processing only the bare form is allowed, because a `tool_result` block there can't have a `status` field at all.